**Recommended reply text for an interrupted `wait` call (Claude Messages API, async tools)**

Async tools let an application answer a slow tool call with `status: "running"` and send the outcome later. Claude calls the `wait` tool when it has nothing else to do until a result arrives. If a user message interrupts a held `wait` call and a call stays running, Anthropic recommends adding a space and this text to the end of the wait answer's `content`:

```text
If a message from the user follows that you have not answered and it needs a tool call, make that call now. Otherwise write your reply in a response with no call, even if you can only say that the work is still running. Do not call wait in that response.
```